Eight tools, each with a name starting `read_`, give an LLM access to Celayix workforce management data. They are `read_qualifications`, `read_time_off_requests`, `read_shift_log`, `read_services`, `read_sites`, `read_customers`, `read_shifts` and `read_employees`. Together they make up the tool set of the Celayix plugin, which Celayix makes and which is listed in the Claude marketplace.